Troubleshooting risk detection on a self-hosted Claude Managed Agents server begins with reading, and a restart comes later: search the server log first, before you change anything. How you get that log depends on where the server runs. A Kubernetes deployment gives it through this command, in the `cma-server` namespace:

```bash
kubectl -n cma-server logs -l anthropic.com/role=server --tail=-1 --prefix
```

For a stack on Docker Compose, ask for the `migrate` and `cma-server` logs together:

```bash
docker compose logs migrate cma-server
```